`EnvironmentCreateParams`, from `anthropic::types::beta::environments` in the Anthropic Rust SDK, describes a new Claude Managed Agents (beta) environment. Its `new` function takes the name, and `.config(...)` accepts a `BetaCloudConfigParams` for a cloud environment. Passing the params to `client.beta().environments().create` returns an object whose `id` identifies the environment.

```rust
use anthropic::types::beta::environments::{
    BetaCloudConfigParams, BetaLimitedNetworkParams, EnvironmentCreateParams,
};

let network = BetaLimitedNetworkParams::new();
let params = EnvironmentCreateParams::new("my-dev-env")
    .config(BetaCloudConfigParams::new().networking(network));
let environment_id = client.beta().environments().create(params).await?.id;
```